Six weeks before her busy period ends, Lucia, who supplies lawn care crews, is surprised that the suggested order is smaller than the usual 60 days of stock. Some of it she would happily keep until next year.

The inventory-planner skill in Anthropic's Small Business plugin caps orders at a season end date the owner names. Its seasonality reference explains that sizing 60 days of stock at the busy rate, six weeks before the busy period ends, "buys a month of stock for a month that will not happen", and that stock stays on the shelf until next year at the old cost.

Lucia can override the cap whenever she wants. Some items are worth carrying over, like a filter that keeps fine while its price only goes up. For others, a slow off-season tail is where cash gets stuck. She decides with the capped and uncapped numbers both shown.